**Every MCP client that shows icons has to handle SVG, right? I was going to ship only SVG icons from my server.**

That isn't guaranteed. For clients that support rendering icons, the Model Context Protocol specification (2026-07-28) makes only two formats mandatory: PNG (`image/png`) and JPEG (`image/jpeg`, plus `image/jpg`). Both are considered safe and universally compatible. SVG (`image/svg+xml`) and WebP (`image/webp`) are at the SHOULD level, meaning recommended. SVG also needs security precautions, since the file may hold executable content, and consumers are permitted to disallow specific file types. The `icons` property is an array, so you can offer a PNG or JPEG alongside the SVG.